# Authenticating a request for chat project analytics

Reading per-project chat activity through the Claude API takes a key scoped to `read:analytics`, used by an organization on a Claude Enterprise plan. In Anthropic's curl example for Get Chat Project Usage, that key is read from the `ANTHROPIC_API_KEY` shell variable and sent as a bearer token:

```bash
curl https://api.anthropic.com/v1/organizations/analytics/apps/chat/projects \
    -H 'anthropic-version: 2026-10-21' \
    -H "Authorization: Bearer $ANTHROPIC_API_KEY"
```

The header doing the authentication is `Authorization`, written as `Bearer`, a space, and then the key.